Over 100,000 developers worldwide write, review and ship code with help from AI agents made by one Claude customer, according to a case study that Anthropic published for its Claude Platform. That customer is Bito, a company whose business is AI agents for software development and whose agents are built with Claude.